**I'm reviewing a PR that always treats Claude's reply as the final JSON. The request sets `output_config.format` and also has a `strict: true` tool. Is that safe?**

No, flag it. Using JSON outputs and strict tool use in one Claude API request is allowed, and each also works independently. With both present, though, a model such as `claude-opus-5-6` has two possible moves. It might call the tool first, which arrives as a `tool_use` block, or it might answer with the JSON, which arrives as a `text` block.

The code should look at the type of each content block before acting: handle `tool_use` as a tool call, and parse `text` as the JSON that follows the response schema.